An internal operations bot has two custom tools. One looks up an order and returns in a couple of seconds. The other starts a reconciliation job on a separate accounting system and takes minutes. The developer wonders whether both should answer Claude early and deliver their outcome later.

Only the reconciliation job should. Async tools on the Claude Messages API let an application answer a call at once with a `tool_result` whose `status` is `"running"` and send the real result afterward. They are meant for custom tools that take minutes, such as a test run, a build, or a job on another system.

For the order lookup, an ordinary tool result is simpler. Sending a result later usually costs another request and a response, which makes little sense for a tool that returns in seconds.